**Q: Why might one customer show up twice in a ranking, with concentration looking too high, even when growth-pulse is using a single data source?**

Double-counting can happen inside one tool's report. The growth-pulse skill in Anthropic's Small Business plugin warns that the sales-by-customer summary returns both a parent summary row and a separate total row for the same customer. If both rows stay in, that customer lands in the list twice and the concentration figure comes out too high. The skill tells Claude to filter out rows marked as totals before ranking customers or computing concentration.